**My code always sets `billing_policy` so the payer is explicit. For requests we pay for under Linked billing, can I skip the beta header?**

You can't. Spelling out `bill_to` as `"self"` means the request sends `billing_policy`, and in Linked billing (a beta feature of Claude Platform OAuth apps) that field needs the `user-profiles-billing-2026-10-01` beta header whoever pays. In the Python SDK, call `client.beta.messages.create`, list the header in `betas`, and keep passing the customer's user profile ID:

```python
import anthropic

client = anthropic.Anthropic()

message = client.beta.messages.create(
    model="claude-opus-5-6",
    max_tokens=1024,
    messages=[{"role": "user", "content": "Hello, Claude"}],
    betas=["user-profiles-billing-2026-10-01"],
    user_profile_id="uprof_01HV9Z",
    billing_policy={"type": "billing_policy", "bill_to": "self"},
)
```

Omitting `billing_policy` also makes you the payer, and then the header becomes optional.